Validating model output becomes the application's job when an organization with customer-managed encryption keys moves traffic from Claude Opus 5.5 to Claude Fable 5.2. Strip two settings from each migrated request: `output_config.format` and `strict: true`. Both belong to structured outputs, a feature that works with Claude Opus 5.5 in CMEK organizations but that Claude Fable 5.2 lacks there.